**Q: Our finance lead has the Billing role in our Claude organization but isn't an Admin. When Claude Platform OAuth says "administrator," is she included?**

She is. Within Claude Platform OAuth, which is in beta, an administrator is any member of a Claude organization (an organization account with Anthropic) who has the Admin role or the Billing role. Holding either one is enough, so your finance lead qualifies under that term just as an Admin would.

That definition is scoped to Claude Platform OAuth only. The same goes for its other defined terms, such as "connection," "user profile," and "identity provider," so don't carry this meaning of "administrator" over to other parts of Claude Platform.